**`response.content` and the order of blocks**

`response.content`, in the Claude Python SDK, lists the blocks of a Messages API response. Thinking blocks, which represent Claude's reasoning, come ahead of the answer, so the first item isn't always the text you want. Loop over the list and select by type:

```python
import anthropic

client = anthropic.Anthropic()
response = client.messages.create(
    model="claude-opus-5-6",
    max_tokens=16000,
    thinking={"type": "adaptive"},
    messages=[{"role": "user", "content": "Is 1,001 a prime number?"}],
)

for block in response.content:
    if block.type == "text":
        print(block.text)
```